**Finding cost that has no inference region set**

Some rows in the Claude API's organization cost report have no inference region set. The value that matches them is `not_available`, which sits beside `us` and `global` as the accepted entries of the `inference_geos[]` filter. When the goal is to compare regions, the dimension to group on is `inference_geo`, which breaks spend out by region. Both work on the Get Cost By Dimension endpoint, which is in beta, requires the `analytics-usage-cost-2026-08-24` beta header, and rejects requests from organizations with HIPAA readiness enabled.

```http
GET /v1/organizations/analytics/cost?starting_at=2026-09-01T00:00:00Z&inference_geos[]=not_available
anthropic-beta: analytics-usage-cost-2026-08-24
```